# One API, three descriptions: type surfaces in the Anthropic SDK for Ruby

The Anthropic SDK for Ruby, published as the `anthropic` gem, holds its generated code in three parallel forms. The Ruby implementation lives in `lib/` and is documented with YARD comments, which Solargraph reads. Sorbet signatures live in `rbi/` as `.rbi` files, consumed by Sorbet and Tapioca. RBS signatures live in `sig/` as `.rbs` files, consumed by Steep and ruby-lsp. The `.rbi` files repeat the YARD prose, whereas the `.rbs` files contain none.

Nothing automated checks either signature set against the implementation. `steep check` validates `sig/` on its own, and Sorbet reads `rbi/` and `examples/`. Agreement is therefore kept by code review, which regularly catches a keyword present in `lib/` but missing from a signature, or a documented block signature that differs from what the code yields.

Hand-written helpers are less uniform, because not all of them have the three surfaces yet. The repository's CLAUDE.md, its contributor guide, asks people to update whichever surfaces exist for the code they touch and to give every new public helper all three.

Tooling visibility also shapes class design. Public value objects such as `Anthropic::APIRequest` and `Anthropic::APIResponse` are plain classes whose readers are declared explicitly in `lib/`, `rbi/` and `sig/`. They avoid `Data.define` and `Struct`, since language servers, Sorbet and Steep cannot see the members those constructs synthesize.

The `.rbi` files matter outside the repository too. Sorbet upgrades have, in the past, turned previously valid `.rbi` output into errors for downstream Tapioca users. For that reason CLAUDE.md says that when the `sorbet` version in the lockfile moves, the contributor runs the full `rake typecheck` and fixes `rbi/` in the same pull request.